**Claude Code debug log line: `<name> is not offered`**

`<name> is not offered` is the debug log line Claude Code writes for a skill or custom command that it did not load because it refused the name the item goes by. That name can be a skill's directory name, a command file's name, or a command file's subfolder. The consequence is total for that item: the `/` menu has no entry for it, and Claude can't invoke it. The startup notice "skill or command name refused" counts it among the refused names.